**If–then rules inside the suggested advisor prompts**

Anthropic suggests two system prompt blocks for coding executors that use Claude's advisor tool, a beta feature (type `advisor_20260301` in the Messages API) through which the working model consults a stronger one such as `claude-opus-5-6`. One block covers timing and the other covers how to treat advice. Much of their content reduces to conditions.

**Whether to call**

- If the task is longer than a few steps, call at least twice: once before committing to an approach and once before declaring done.
- If the task is short and reactive, with the next action dictated by tool output just read, repeated calls aren't needed. Most of the value arrives on the first call, before the approach crystallizes.
- If errors recur, the approach isn't converging or results don't fit, call.
- If a change of approach is under consideration, call.
- If the work seems complete, first write the file, save the result or commit the change, then call. An advisor call takes time, and only a durable result persists should the session end during it.

**What to do with the answer**

- If nothing contradicts the advice, give it serious weight.
- If a followed step fails empirically, or primary-source evidence (the file says X, the paper states Y) contradicts a specific claim, adapt.
- If a self-test passes, don't treat that as a rebuttal. It indicates that the test doesn't check what the advice is checking.
- If data already retrieved disagrees with the advisor's direction, don't switch silently. State both sides in one more call and ask which constraint breaks the tie. The advisor saw that evidence but may have underweighted it, and a reconcile call is cheaper than pursuing the wrong branch.